**My understanding is that the actvox-team-setup skill only handles brand-new ActVox workspaces. Ours already exists and is a mess. Am I out of luck?**

You are not, because the skill covers reorganizing as well. In the ActVox plugin for Claude, actvox-team-setup is for when a user wants to set up or reorganize an ActVox workspace for a team, a project or a client. Its marketplace description names four things it deals with: sections, a task board, a status page and ACTVOX.md. The skill interviews you first and then proposes an exact structure, so the questions come before the proposal. An existing workspace that needs a new arrangement falls within that description.